**The "Model IDs and versioning" page**

"Model IDs and versioning" is a Claude Platform page that explains how three things work: model IDs, aliases, and pinned snapshots. Its URL is https://platform.claude.com/docs/en/about-claude/models/model-ids-and-versions. A model ID is the string that identifies a Claude model on a given platform. Claude Opus 5.5, for example, has the ID `claude-opus-5-5` on the Claude API and `anthropic.claude-opus-5-5` on Amazon Bedrock.